**What goes in the first argument of the Python preview helper?**

*I figured `accumulate_managed_agents_event` keeps state internally, so I'd just hand it Claude Managed Agents events. It wants two arguments, though.*

The state travels through you. In the Python SDK for Claude Managed Agents (beta), `accumulate_managed_agents_event` takes the previous preview snapshot, or `None` when there is none yet, followed by the stream event. It folds `event_start` and `event_delta` events into an `agent.message` snapshot, and the complete, buffered `agent.message` replaces that snapshot.

For starts and deltas, check the result against `None` before storing it in `previews`, your dictionary keyed by event ID:

```python
case "event_start":
    snapshot = accumulate_managed_agents_event(None, event)
    if snapshot is not None:
        previews[event.event.id] = snapshot
case "event_delta":
    preview = accumulate_managed_agents_event(previews.get(event.event_id), event)
    if preview is not None:
        previews[event.event_id] = preview
```